Running the `print-access-token` subcommand of `gcloud auth application-default` tests whether Application Default Credentials (ADC) are working. That matters for Claude Models on Google Cloud (Anthropic managed), because its SDK client obtains the Google access token from ADC unless a token provider or credentials object is passed.

```bash
gcloud auth application-default print-access-token
```

The command prints an access token drawn from ADC.